Couriers using a delivery dispatch app read answers on small screens, so the C# developer wants to slip in a "be brief" message right after each weather lookup.

The C# SDK's beta tool runner, which normally runs tools and appends history itself, lets the code take over message history for a turn. The loop finds the tool use block with `TryPickToolUse` and leaves state alone when there is nothing to run, so the loop exits normally. Otherwise it executes `getWeatherTool` and builds a `BetaToolResultBlockParam`. `PushMessages()` disables the auto-append, so it must carry the assistant turn, the tool result, and the follow-up.

```csharp
await foreach (var message in runner)
{
    var toolUseBlock = message
        .Content.Select(block => block.TryPickToolUse(out var toolUse) ? toolUse : null)
        .FirstOrDefault(toolUse => toolUse is not null);

    if (message.StopReason != "tool_use" || toolUseBlock is null)
    {
        continue;
    }

    var toolResult = new BetaToolResultBlockParam(toolUseBlock.ID)
    {
        Content = await getWeatherTool.ExecuteAsync(toolUseBlock, default),
    };

    runner.PushMessages(
        new BetaAssistantMessageParam
        {
            Content = new BetaMessageContentParam(
                JsonSerializer.SerializeToElement(
                    message.Content.Select(block => block.Json).ToArray()
                )
            ),
        },
        new BetaUserMessageParam { Content = new List<BetaContentBlockParam> { toolResult } },
        new BetaUserMessageParam { Content = "Please be concise in your response." }
    );
}
```